An alert wakes the on-call engineer at a game-localization studio. The monitor counts every entry about dropped reasoning, and the count jumped after translation chats failed over to a second Claude model overnight. She wonders what broke and what it cost.

The entry names answer both questions. Preserved thinking applies two checks to a replayed `thinking` block. The model check asks whether the current model reads blocks from the model that produced it, and a block it cannot read is dropped. Those drops appear as `model_binding_mismatch`; after a model switch they are expected and unbilled. The prefix check asks whether the conversation before the block is unchanged, and its `prefix_binding_mismatch` entries are the only ones that point to a problem in the studio's code.

She narrows the alert to `prefix_binding_mismatch`. The response's `input_transformations` appears only with the beta `thinking-binding-controls-2026-08-01`.